**Q: New to all this. We close on Sundays, and I'd like our GoHighLevel bot to follow our schedule. Is there a way to handle timing with the AI Agents for GoHighLevel plugin?**

Timing belongs to the `set-agent-hours` skill in MakeBox's AI Agents for GoHighLevel plugin for Claude. It sets when a GoHighLevel AI agent may answer or follow up. The settings it covers include working hours, days off, the message sent outside hours, pauses after a person writes, and the time zone. In your case Sunday would be a day off, and the outside-hours message is another setting you can define. The schedule concerns follow-ups as well as answers, since the skill covers both.